**Q: Min and max seats on the Claude Team plan for scientists?**

One at the low end and 25 at the high end. The Claude Team plan for scientists, Anthropic's discounted Team subscription for verified academic and non-profit research groups, allows from 1 to 25 seats per group. A principal investigator (PI) who needs a single seat is within range, and so is a lab that adds postdocs, graduate students, and researchers until it reaches 25 seats. A group that needs 30 seats is over the per-group limit.